**`message.content` can hold several blocks**

`message.content` is the list of content blocks in a Claude API response, and each block has a `type`. In the output of the Claude Cookbook calculator tool recipe (April 3, 2024; Python SDK; model set to `claude-opus-4-1`), a response with stop reason `tool_use` carried two blocks: `text` first and `tool_use` second. The tool call was not at the start of the list, so the recipe filters by type:

```python
tool_use = next(block for block in message.content if block.type == "tool_use")
```